**Q: I run the WAF in front of our webhook receiver. What static rules can I write to admit MCP event deliveries?**

SEP-3415 (the MCP Events extension, created 2026-10-05) defines a delivery profile that a web application firewall, API gateway or ingress controller can rely on. Deliveries are HTTP `POST` only, and they use `Content-Type: application/json`. Four headers are present on every delivery:

- `webhook-id`
- `webhook-timestamp`
- `webhook-signature`
- `X-MCP-Subscription-Id`

Your WAF MAY drop requests that lack any of these headers as a cheap pre-filter. That rule only checks that the headers are present. The HMAC signature remains the actual security boundary, so the receiver still has to verify it on the requests that the WAF lets through.